**What does `--dev` do in MCP Inspector? Do I need it while developing my MCP server?**

The `--dev` flag is about developing the Inspector, not your server. Normally the MCP Inspector's web client runs from a pre-built bundle. Passing `--dev` runs the Vite dev server instead of that bundle, which is useful when you are working on the Inspector itself.

```bash
mcp-inspector --web --dev
```

It is a web-only flag. The `mcp-inspector` binary is a launcher that forwards arguments to one of three clients (web, CLI or TUI), and each client defines its own flags. Only the web client, which is the default and can be selected explicitly with `--web`, defines `--dev`.